A veterinary clinic owner worries that an automated assistant might deliver a job offer to the candidate before she has checked it. In the worked example for the job-post-builder skill in Anthropic's Small Business plugin, Claude prepares the offer letter in a DocuSign envelope, the package that goes out for signature, then saves it as a draft and does not send it.

Claude returns the draft URL and tells the user to review it before confirming Send. The example sets pass criteria for this step: the user opens the draft URL, sees correct signature placement, and can send with one click. The envelope status is "Draft" until the user acts. This matches the plugin's general rule that every skill pauses before taking action: "nothing sends, posts, or gets paid without your say-so."